**Claude says it has no `mcp__claude-in-chrome__*` tools in my terminal session. I'm fairly sure Chrome is switched on. How do I diagnose this?**

Those are the browser tools from Claude Code's Chrome integration, which works through the Claude in Chrome extension. In the same Claude Code CLI session, run `/chrome` and read the `Status` line. If it says **Enabled**, first ask Claude again to use the browser tools. Should Claude still not have them, run `/permissions` and remove any deny rule on `mcp__claude-in-chrome`. The `Status` line can instead show Not connected, Turned off in /mcp, or Not enabled in this session, each with a different fix. If the `/chrome` command isn't available at all, check the prerequisites, such as a direct Anthropic plan and signing in with `/login`.